The wait tool entry (`wait_20261101`) is tied to the conversation's history under async tools on the Claude Messages API, not to what is currently running. If `messages` holds a running result, meaning a `tool_result` with `status: "running"`, the request must list the wait tool in `tools`. The same goes for a late result, which is a further `tool_result` sent afterward for that call. The requirement continues after every call has ended. Async tools work on Claude Opus 4.8 and newer models.